A platform engineer is templating infrastructure and fills every location field from one shared variable, which holds values like `us-east-1`. He is about to reuse it for the location setting on an encryption key record in his company's Claude organization.

That variable does not fit. In the Claude API's beta Update External Key endpoint, `POST /v1/organizations/external_keys/{external_key_id}`, the `geo` body parameter sets the data residency geo of an external key config (the organization's CMEK record). Only `"us"` is supported. The parameter is optional and nullable.

```json
{"geo": "us"}
```

A value like `us-east-1` appears elsewhere, as the `region` inside an AWS `provider_config`. Timing matters too: `geo` cannot be changed once any workspace references the config. If his template is only changing another field, it can omit `geo`, which is then left unchanged.